**Where the extra cents past an agent's cap come from**

A few cents over the limit, such as 53 cents of reported `list_cost` against a 50-cent cap, is normal for a paused Claude Managed Agents (beta) session and signals no billing error. Each thread may finish one model request that crosses the line. The tool calls from that response then execute, adding any web searches and running time to the total. For this reason a session budget should be sized as a bound on new work, with margin above it.